An executive assistant plans to skim a summary each morning in two minutes and wants to know its layout in advance, so that she can go straight to the right part.

The digest skill in Anthropic's Enterprise Search plugin gives Claude an output template. It opens with a title, the sources scanned and the action items as a checkbox list:

```
# [Daily/Weekly] Digest — [Date or Date Range]

Sources scanned: ~~chat, ~~email, ~~cloud storage, [others]

## Action Items (X items)
- [ ] [Action item 1] — from [person], [source] ([date])
```

The `~~` names are placeholders for tool categories. Every action item carries a person, a source and a date. After Action Items come Decisions Made, then the topic or project groups with source attribution, then Mentions, and then Documents Updated, which records who modified each document and what changed.